# Decision guide: what to do with messages from a Claude Agent SDK `query` loop

The `query` function of the Claude Agent SDK runs a loop that continues while Claude thinks, calls tools, observes what they return and picks its next step. Every iteration hands your code a message: reasoning, a tool call, a tool result or the final outcome. Iteration ends once Claude completes the task or runs into an error. You have three ways to handle those messages.

**Filter and print live** when a person is watching the terminal. In Python, with `AssistantMessage` and `ResultMessage` imported from `claude_agent_sdk`, this goes inside the `async for` loop:

```python
if isinstance(message, AssistantMessage):
    for block in message.content:
        if hasattr(block, "text"):
            print(block.text)  # Claude's reasoning
        elif hasattr(block, "name"):
            print(f"Tool: {block.name}")  # Tool being called
elif isinstance(message, ResultMessage):
    print(f"Done: {message.subtype}")  # Final result
```

TypeScript checks the `type` field in place of a class, inside the `for await` loop:

```typescript
if (message.type === "assistant" && message.message?.content) {
  for (const block of message.message.content) {
    if ("text" in block) {
      console.log(block.text); // Claude's reasoning
    } else if ("name" in block) {
      console.log(`Tool: ${block.name}`); // Tool being called
    }
  }
} else if (message.type === "result") {
  console.log(`Done: ${message.subtype}`); // Final result
}
```

Notice where the blocks live. Python reads `message.content`, whereas TypeScript reads `message.message.content`. Both languages take the final result from `message.subtype`.

**Leave the stream unfiltered** when you are debugging. You then see the raw message objects, with system initialization and internal state included. Outside of debugging, that amount of output is noise.

**Collect and read later** when live output has no value to you. Gather the messages inside the loop, then go through them after the loop has ended.